Twelve operations, nine path templates and five tags: those are the coverage figures that the Zoom plugin's Workforce Management reference, in Anthropic's `knowledge-work-plugins` repository, gives for the Zoom Workforce Management API. A tag is a grouping of related operations. Organizational Groups is the largest tag, with 5 operations, and Schedules is the smallest, with 1. The other three tags, Forecasts, Imports and Reports, hold 2 operations each.